**Client tools and server tools in the Claude Messages API**

Client tools and server tools are the two types of tools that the `tools` parameter of the Claude Messages API (`POST /v1/messages`) covers. With a client tool, the model emits a `tool_use` content block, the developer runs the tool using the generated input, and the developer can return the outcome in a `tool_result` block. Server tools are different: every one of them has behavior of its own and is documented individually. The web search tool is one example of a server tool.